**`resume` on the original session after a fork**

`resume`, set to the original session ID with no fork option, continues the original thread in the Claude Agent SDK even after that session has been forked (copied into a new session). Python writes this as `ClaudeAgentOptions(resume=session_id)`, and TypeScript as `options: { resume: sessionId }`. Two observations confirm that the fork left the original history unmodified: the fork's ID differs from the original's, and the original thread carries on as before.

```python
from claude_agent_sdk import query, ClaudeAgentOptions, ResultMessage


async def continue_original(session_id):
    async for message in query(
        prompt="Continue with the JWT approach",
        options=ClaudeAgentOptions(resume=session_id),
    ):
        if isinstance(message, ResultMessage) and message.subtype == "success":
            print(message.result)
```